**Putting an MCP server under concurrent or sustained load**

To see how a Model Context Protocol (MCP) server holds up under load, a developer can apply concurrent load or sustained load to it. Both kinds are supported by the load testing feature of the MCP Inspector, the reference tool for testing and debugging MCP servers. No separate package is needed for this, because load testing is part of what `@modelcontextprotocol/inspector` offers alongside its interactive and scripted debugging clients.